**Mapping a five-option review form to Anthropic's answer**

A language-learning app has an internal review form with outcomes such as "clear," "minor," "serious," and "unsure," and reviewers may leave it blank. The developer needs to turn the form into the answer that goes back to Anthropic about flagged conversations.

In the Safety Cases API (beta), that answer is the `determination` field of the response request. It's required, and it takes one of two values: `violation` or `no_violation`. It describes the Safety Case (the case Anthropic sent for investigation) as a whole, however many messages it lists.

So the form needs a mandatory overall choice between those two values. In the Python SDK, a case where the team found nothing wrong looks like this:

```python
client = anthropic.Anthropic(api_key=os.environ["ANTHROPIC_ADMIN_KEY"])

case = client.beta.compliance.review.cases.respond(
    "rvc_01Hq3Zt8KpWv5NcR2yLbXs7D",
    determination="no_violation",
)
```

A `violation` also requires `policy_categories`. The optional `verdicts` field handles judgments on individual messages.